When Claude Tag presents a short-lived identity token to Google Cloud, the token's audience is the provider resource name that the admin typed while connecting the identity, stored exactly as entered. Build it from the prefix `//iam.googleapis.com/` plus the provider's full name from Google, using the project number from the Google Cloud console's project dashboard rather than the project ID. An example is `//iam.googleapis.com/projects/123456789/locations/global/workloadIdentityPools/claude/providers/agents`. The place to enter it is the **Workload identity provider** field of the **Connect a Google Cloud identity** dialog.